# Renaming RBAC Groups in the Claude API

An RBAC Group is an organization-level object in the Claude API. RBAC stands for role-based access control, and each group has an ID, a name and a list of role IDs. To change a group's name, an organization calls the Update RBAC Group endpoint:

```
POST /v1/organizations/rbac_groups/{rbac_group_id}
```

The endpoint is part of the beta organization API. The RBAC Groups API as a whole, this endpoint included, is available to Claude Enterprise organizations only. A second limit applies to individual groups: a group that an identity provider provisioned has source type `"scim"`, and the API cannot modify it.

## What goes into the request

Two inputs determine the result, and they travel in different places.

The first is the path parameter `rbac_group_id`, a string. It holds the ID of the RBAC Group to update and is the only path parameter. An ID looks like `rbac_group_012rppKaSVsmTo6NqRDXQXNF`.

The second is the body parameter `name`, the only field in the JSON body. Its type is an optional string or null. A string value has a `minLength` of 1 and a `maxLength` of 255, so an empty string is too short and a 256-character string is too long.

```json
{
  "name": "Engineering"
}
```

The path says which group is affected, and the body says what the group will be called.

## What comes back

The endpoint returns a `BetaRBACGroup` object, which represents the group. After a call with the body above, the `name` field of that object reads `"Engineering"`.